Tracking down a message batch, skill, session or file from a Claude API request takes two steps in the Claude Console once the response's `anthropic-workspace-id` value is known. Step one turns the ID into a workspace name by consulting the Workspaces page, found at `platform.claude.com/settings/workspaces`. Step two happens on a page such as Files, where selecting that workspace is done through the workspace picker.